**"Cannot find symbol" on RequestOptions**

*I added `import com.anthropic.core.opentelemetry.RequestOptions;` for my tracing code in the Anthropic Java SDK and it won't compile. What did I get wrong?*

The package. `RequestOptions` lives one level up, in `com.anthropic.core`. The `com.anthropic.core.opentelemetry` package holds the tracing classes whose names start with `OpenTelemetry`: `OpenTelemetryOptions` for client-level settings, `OpenTelemetryContentMode` for the content mode value, and `OpenTelemetryRequestOptions` for the tracing settings of one call. The correct imports are these:

```java
import com.anthropic.core.RequestOptions;
import com.anthropic.core.opentelemetry.OpenTelemetryContentMode;
import com.anthropic.core.opentelemetry.OpenTelemetryOptions;
import com.anthropic.core.opentelemetry.OpenTelemetryRequestOptions;
```

The similar names make the mix-up easy. An `OpenTelemetryRequestOptions` object gets passed into a `RequestOptions` builder through `.openTelemetry(...)`, so per-call tracing code needs both imports.